The head of operations at a wealth management firm has two groups asking for the same assistant. Her analysts want to install it and work with it directly, while her engineers want to run it behind the firm's own workflow engine. She would rather not maintain two sets of instructions.

The GitHub repository anthropics/financial-services is built for that split. It holds Claude Cowork plugins and Claude Managed Agent templates for financial services, and each named agent, such as Pitch Agent or GL Reconciler, ships two ways from one source. The analysts install the Cowork plugin. The engineers deploy the Managed Agent template through the Claude Managed Agents API via `/v1/agents`. Both use the same system prompt and the same skills. Either way, the agents draft analyst work product for review by a qualified professional, and every output is staged for human sign-off.